**Q: If I type /goal by itself in Claude Code, with nothing after it, I think it shows progress stats. Am I remembering that correctly?**

Yes. `/goal` is the Claude Code command for defining what done looks like so that Claude keeps iterating toward it. Entered without any arguments, it reports two things: how many turns have been taken and how many tokens have been used up to that point.

```
/goal
```

The article "Loop engineering: Getting started with loops" mentions this bare form as one of the ways to review usage while managing what a loop spends.